Turning on native compaction in the Claude API, so that long conversations are summarized automatically, takes two similar strings that are easy to mix up. One identifies the context edit and is the value of the edit's `type` field: `compact_20260112`, with an underscore and no separators in the date. The other identifies the beta and separates year, month and day with hyphens. As a Python argument it reads:

```python
betas=["compact-2026-01-12"]
```

The hyphenated form, `compact-2026-01-12`, is the beta name.